An `org:admin` sign-in with the `ant` CLI gives a person a token for managing a Claude Console organization. These commands alter environment variables, so use a shell reserved for administration:

```bash
ant profile list
unset ANTHROPIC_API_KEY
ant auth login --profile admin --admin
export ANTHROPIC_AUTH_TOKEN=$(ant auth print-credentials \
  --profile admin --access-token)
```

In the profile list, an asterisk marks the active profile. Note which one it is so that you can switch back later.